**Q: My Windows client sometimes joins Zoom meetings as host and sometimes as a regular attendee. How should it decide whether it can record to disk?**

Check host status after joining. According to the Windows local recording guide in the partner-built Zoom plugin (anthropics/knowledge-work-plugins), a participant who is not the host needs to request recording permission. Its `onInMeeting` handler gets the current user from the participants controller and calls `IsHost()`:

```cpp
IUserInfo* myInfo = g_participantsController->GetMySelfUser();
if (myInfo && myInfo->IsHost()) {
    attemptToStartRecording();
} else {
    if (!canStartRecording()) {
        // Wait for onRecordPrivilegeChanged callback
    }
}
```

A host records directly through `attemptToStartRecording()`, the guide's start function. Everyone else runs `canStartRecording()`, the permission check that asks the host when permission is missing. If it fails, the app waits for `onRecordPrivilegeChanged`, the listener callback that reports recording privilege being granted or revoked.